**Where Claude Tag disconnect messages appear**

A disconnect message is the notice Claude Tag posts in Slack when the machine running a thread's session stops mid-turn. Its placement is limited: it shows up in a thread where you're working with Claude, and a direct-message thread counts. Claude doesn't post one in a channel it's only watching, and it doesn't post one from a routine.